Two nearly identical blocks sit in a knitting pattern shop's release script: one for the first request to the agent, and one for a request made mid-deploy. The developer assumed the two needed different shapes.

They don't. In Claude Managed Agents (beta, header `managed-agents-2026-04-01`), each is a `user.message` event, so one Python SDK helper serves both:

```python
def send_message(text: str) -> None:
    client.beta.sessions.events.send(
        session_id,
        events=[{"type": "user.message", "content": [{"type": "text", "text": text}]}],
    )
```

With async tools, which let a custom tool run in the background while the agent receives more messages, the client calls this helper twice. After opening the event stream, it sends `send_message("Deploy main to staging.")`. Once the deploy call's event has arrived and the tool has been started, it sends `send_message("While that runs, draft the release note.")`. The `session_id` value begins with `sesn_`.